A repository's `.mcp.json`, the file that configures MCP servers, is not loaded by Claude Tag. When Claude clones a repository it has been granted, it loads `CLAUDE.md` and `.claude/rules/*.md` and leaves `.mcp.json` out. Committing that file to the repository therefore gives Claude Tag no MCP server. The server has to reach Claude another way, either as a connector or through an attached plugin that contains the `.mcp.json`, with the server's credential added.